**The chdb-sql skill**

`chdb-sql`, a skill in the ClickHouse Best Practices plugin in Claude's marketplace, is meant for users who want to run SQL, especially analytical SQL. Its description lists four kinds of target: local files in parquet, csv or json format, URLs, S3 paths, and remote databases. The remote systems it names include Postgres, MySQL, MongoDB, ClickHouse Cloud, Iceberg and Delta Lake.